**What does a successful response look like after denying a connector request with the Claude API? I need the field names for parsing.**

A `200` from Deny Connector Request (`POST /v1/organizations/connector_requests/{directory_connector_id}/deny`) returns a Connector Request object with `type` set to `connector_request`. This example shows the shape; its values are illustrative:

```json
{
  "blocked": true,
  "connector_id": "connector_id",
  "created_at": "2019-12-27T18:11:19.117Z",
  "directory_connector": {
    "id": "id",
    "description": "description",
    "directory_url": "directory_url",
    "name": "name",
    "type": "directory_connector",
    "url": "url"
  },
  "latest_requested_at": "2019-12-27T18:11:19.117Z",
  "resolution_id": "resolution_id",
  "resolved_at": "2019-12-27T18:11:19.117Z",
  "resolved_by": {
    "email_address": "email_address",
    "name": "name",
    "type": "user_actor",
    "user_id": "user_id"
  },
  "status": "approved",
  "type": "connector_request"
}
```

There is no top-level `id`, because the object is addressed by `directory_connector.id`. The endpoint is in the beta Connectors API, requires `anthropic-beta: ce-connectors-2026-09-16`, and is for Claude Enterprise organizations without HIPAA readiness enabled.